**What is `_additionalProperties()` with the leading underscore good for?**

*It popped up in auto-complete on a Claude API response object in my Java project. I haven't dared to touch it.*

That method is how the Anthropic Java SDK gives you access to undocumented response properties. The SDK is typed for convenient use of the documented Claude API, but it also supports parts of the API that are undocumented or not yet supported. When a response contains a property of that kind, `_additionalProperties()` is the method to read it with.

It handles the response direction. For sending undocumented parameters in a request, the SDK has separate methods: `putAdditionalHeader`, `putAdditionalQueryParam` and `putAdditionalBodyProperty`.